**How to join the Claude Duet waitlist and set up the app**

Claude Duet, a research preview of Claude that you message like a person, is open by invitation to Pro, Max, and Ultra subscribers whose Claude account is in the US, India, Indonesia, Brazil, or Japan.

*Join the waitlist*

1. Go to claude.com/product/claude-duet and select "Join the waitlist."
2. Enter your name and email address. If you already use Claude, enter the address on your Claude account.
3. Choose your Claude plan and your phone type, iPhone or Android. You can also say what you do and what you'd hand off first.
4. Select "Submit." An email arrives when it's your turn.

Check the address in step 2 before you submit. Access is tied to it, so you may not get in if it differs from your Claude account's address or from the Google or Apple account on your phone.

*Set up after the invitation arrives*

1. Open the invitation email on your phone.
2. Follow the setup steps for iPhone or Android, using the Apple or Google account linked to the email address you gave on the waitlist.
3. Open Claude Duet and sign in with your Claude account.

The app can take a few minutes to become available after you accept the invitation.

Once you're signed in, you don't need to rebuild your Claude setup. Claude Duet runs on your Claude account, so your memory, skills, and connectors are there from your first message. It also follows your account settings, and what it does draws on your plan's usage limits.